An IT administrator is reviewing an add-on before approving it for the product team, and she wants the exact list of operations that would let Claude build new parts of a form.

The Ninout connector, the official Claude connector for the platform behind Ask One, CREATIVE SURVEY, and Fan Fan Fan, lists these tools for creating and adding elements:

```
create_survey
create_question
add_answer_item
create_sub_item
create_logic
create_collector
create_complete_action
create_variable
create_questionnaire_variable
create_lookup
create_ai_lookup
create_service_integration
```

Eleven of these names begin with `create_`, and `add_answer_item` is the one that begins with `add_`. They sit alongside the connector's stated abilities to design questions, choices, and branching logic and to configure lookups and service integrations. Her approval note should also record that a contract for the Ninout MCP option is required.